**Connection metadata in MCP tunnels on Claude Platform**

Connection metadata is what Cloudflare, the outbound transport provider and a subprocessor for the MCP tunnels research preview, receives about your tunnel. It covers:

- the egress IP address of the host running cloudflared (Cloudflare's tunnel connector)
- a cloudflared host fingerprint
- connection timing and byte-volume
- your tunnel's `*.tunnel.anthropic.com` subdomain

Model Context Protocol (MCP) request and response payloads are not included, as Cloudflare cannot read them. Anthropic's agreement with Cloudflare restricts how this telemetry is used.